A math-tutoring service was first built on an earlier Claude model, where the developer hand-picked how many tokens the model could spend reasoning on each problem. Running the service on Claude Opus 5, she is looking for the right way to influence how hard it works on a question.

Her old setup was extended thinking, the manual `budget_tokens` mode on earlier models. Claude Opus 5 uses adaptive thinking. In that mode the model decides how much to think, and the effort parameter steers that decision.

For the tutoring service, this means effort is the control to work with, in place of a hand-tuned token count for each type of problem. If she leaves effort unset, Claude Opus 5 on the Claude API uses its default, `high`.